Oskar built a document extraction skill on his own computer and pointed to its helper files with full paths starting from his home folder. When he shared the directory with a coworker, those paths led nowhere. The Agent Skills format says how `SKILL.md` should point to other files in the skill: with relative paths from the skill root, which is the directory that contains `SKILL.md`. The same form serves for a linked document and for a script to run:

```markdown
See [the reference guide](references/REFERENCE.md) for details.

Run the extraction script:
scripts/extract.py
```

Oskar rewrites each path so that it starts at the skill's own directory, as `references/REFERENCE.md` and `scripts/extract.py` do, with nothing about his machine in front.